The server API key is the credential that a client presents to a self-hosted Claude Managed Agents server. It takes the place of the Claude API key that the same client would use with Anthropic's hosted Managed Agents service. The only other difference in how a client connects is the base URL, which becomes the address of your server. Both deployments expose the same API, so code written for the hosted service can call your server once it has that key and that address.